Sofia develops software for remote architecture reviews, where one person may share a screen and a whiteboard together. She needs to keep each stream's receiver separate, avoid signing up twice and avoid leaking objects. The Zoom plugin's raw-data screen-share example for the Zoom Video SDK (`anthropics/knowledge-work-plugins`) keeps a map with one delegate, the frame-receiving object, per share action, the object representing a specific share stream.

```cpp
std::map<IZoomVideoSDKShareAction*, ShareRawDataDelegate*> shareDataDelegates_;

if (shareDataDelegates_.find(pShareAction) != shareDataDelegates_.end()) {
    return;  // Already subscribed
}
```

After calling `subscribe`, the example stores the delegate only on success and deletes it on failure:

```cpp
if (ret == ZoomVideoSDKErrors_Success) {
    shareDataDelegates_[pShareAction] = delegate;
} else {
    delete delegate;
}
```

The map therefore holds only working subscriptions, each keyed by its own share action.